**Custom skill or prebuilt skill for Word documents on self-hosted Managed Agents?**
*I've heard prebuilt is always simpler, so I was going to name `docx` in the agent.*

On a self-hosted Claude Managed Agents server, go with a custom skill. The prebuilt skills (`docx`, `pdf`, `pptx`, and `xlsx`) aren't available there, and the server refuses any agent that names one of them. The source for those skills is at https://github.com/anthropics/skills. Take the Word skill's source from that repository, upload it to your server as a custom skill, and have your agent use the custom skill in place of `docx`. The same workaround applies to the PDF, PowerPoint, and Excel skills.